Shorter replies from Claude Opus 5 come from prompting for length. Turning effort down is not a dependable way to get them, because on this model effort governs the volume of thinking while the visible text may stay about as long as before. Put the length requirement in the prompt, and treat `output_config.effort` in the Messages API as the thinking control.